**One request turns a model on for the whole account**

In a commercial AWS account, a single request to a Claude model on Amazon Bedrock accepts its end user license agreement and makes AWS enable it account-wide. People using Claude Desktop on 3P need no AWS Marketplace permissions themselves. The administrator sends such a request for every model being deployed, and the console's playground is one place to do it. Beforehand, the administrator picks the model and submits any use case details AWS requests, in the **Model catalog** of the Amazon Bedrock console for the deployment's region.